# Worked example: summarizing saved `Read` and `Edit` results

A team runs TypeScript Agent SDK v0.3.317 and wants a one-line summary of each file operation in stored sessions. Some sessions were produced by Claude Code versions before v2.1.317, so their `Read` results can have the type `"file_unchanged"`, which v0.3.317 removed from `FileReadOutput`. The team declares that type locally and casts `tool_use_result` on the user message that carries the Read result.

```typescript
import type { SDKUserMessage } from "@anthropic-ai/claude-agent-sdk";
import type { FileEditOutput, FileReadOutput } from "@anthropic-ai/claude-agent-sdk/sdk-tools";

type FileUnchanged = {
  type: "file_unchanged";
  file: { filePath: string };
  source?: "seeded";
};

function readResult(message: SDKUserMessage) {
  return message.tool_use_result as FileReadOutput | FileUnchanged;
}

function summarizeRead(message: SDKUserMessage) {
  const result = readResult(message);
  if (result.type === "file_unchanged") return `${result.file.filePath}: unchanged`;
  if (result.type !== "text") return result.type;
  const { filePath, truncatedByTokenCap, notText } = result.file;
  if (notText) return `${filePath}: Edit would refuse (${notText})`;
  return truncatedByTokenCap ? `${filePath}: first page only` : `${filePath}: read`;
}

function summarizeEdit(edit: FileEditOutput) {
  const diff = edit.gitDiff;
  return diff
    ? `${edit.filePath}: ${diff.status}, +${diff.additions} -${diff.deletions}`
    : `${edit.filePath}: ${edit.structuredPatch.length} hunks`;
}
```

`summarizeRead` branches on `type` and then examines two optional fields of the `"text"` variant. `notText` explains why the `Edit` tool would refuse the file, with one of five values: `utf16be`, `utf32le`, `not_utf8`, `nul` or `utf16le_odd_length`. `truncatedByTokenCap` is true when a whole-file read went over the token cap and was auto-paginated, leaving a partial first page in `content`.

`summarizeEdit` takes a `FileEditOutput`, the structured diff the `Edit` tool returns. Because `gitDiff` is optional, the function uses its `status` (`modified` or `added`) and counts only when it exists, and it skips the `patch` text. Otherwise it counts the `structuredPatch` hunks, each of which has `oldStart`, `oldLines`, `newStart`, `newLines` and `lines`. A longer report could add `oldString`, `newString`, `userModified`, `replaceAll` and `originalFile`, which is a string or null.